**Keeping the Claude Code hint tag out of direct CLI runs**

Someone who types a CLI command by hand shouldn't see the `<claude-code-hint />` line, the tag that asks Claude Code to offer the CLI's official-marketplace plugin. To avoid printing it for them, make the output conditional on the environment and stay silent unless a Claude Code variable is present. Two variables serve this purpose: `CLAUDECODE`, which all Claude Code versions provide, and `CLAUDE_CODE_CHILD_SESSION`, available from v2.1.172.